A reviewer in the code-modernization plugin for Claude Code can look at a narrow, medium or full set of undecided business rules. The narrowest set is used when nothing is specified: P0-priority rules showing a suspected defect, an SME question or confidence below High, along with any rule mentioned in the open questions of the brief. That set is called `flagged`. Passing `p0` widens the review to all P0 rules, and passing `all` includes each remaining rule. The choice is the scope argument, the second argument of the `modernize-review` command.